Lena, a technical writer, is adding two sample programs to `anthropic-sdk-typescript`: one for the Claude API directly and one for the Bedrock platform client. She has to decide what to put in the field that names the model in each.

The repository's CLAUDE.md file has a rule for both. Examples use a current model ID, or the generated constant for one. The README's getting-started example names its model this way:

```js
const message = await client.messages.create({
  max_tokens: 1024,
  messages: [{ role: 'user', content: 'Hello, Claude' }],
  model: 'claude-opus-5-6',
});
```

Bedrock examples follow a further requirement. They use an inference-profile model ID, which carries either a `global.` prefix or a regional one such as `us.`. Lena picks a current ID for the first sample and a prefixed inference-profile ID for the Bedrock one.